Suppose your desktop driver implements `zoom`, but one deployment should run without it. You don't need to delete the method from your `BetaAbstractComputerToolset20260801` subclass. In the Anthropic TypeScript SDK, the beta computer toolset `computer_toolset_20260801` lets you disable a single tool through the options passed at construction. The option that does this is `configs`, and the entry below takes `zoom` out of use:

```ts
import type { BetaComputerToolsetOptions } from '@anthropic-ai/sdk/helpers/beta/toolsets';

// confirm is your approval callback
const options: BetaComputerToolsetOptions = { confirm, configs: { zoom: { enabled: false } } };
```